The Claude Tag changelog entry of Oct 20, 2026, labeled Beta, describes a change to the admin pages alongside its main announcement about setting Claude up for public Slack channels before it joins. According to the entry, in large organizations, edits to plugins, skills and bundles on the admin pages also work while the channel list is still loading.